# Worked example: the two money fields in Get Project Usage

Rows from the Claude API endpoint `GET /v1/organizations/analytics/projects` (Claude Enterprise plan, `read:analytics` scope) hold two amounts, both decimal strings in the minor unit of `currency`. For USD that unit is cents.

Suppose one member used a single product on one day, all of it inside projects A and B, and nobody else used those projects. Her sessions' requests had a list price of 3,000 cents in A and 1,000 cents in B. Her metered overage spend that day, post-discount and pre-credit, was 1,200 cents.

**`attributed_list_price`** reports the rate-card value of the requests: 3,000 cents ($30) for A and 1,000 cents ($10) for B. No discount is applied, and the value does not tie to billed spend.

**`estimated_overage_spend`** allocates her 1,200 cents by list-price share. Project A had three quarters of the list price and receives 900 cents, and B receives 300. The result is an estimate rather than a billing number, and usage outside a project is not represented in it.

**`currency`** is an uppercase ISO-4217 code. It reads `"USD"` whenever either amount is populated. If spend reporting is not enabled for the organization, or spend data is temporarily unavailable, both amounts are null and `currency` is null as well.

## Extending to a week

Sending `starting_date` (UTC, YYYY-MM-DD, inclusive, not before 2026-01-01) turns on rollup mode, which collapses the range into one row per entity. Had project A been allocated 900 cents on each of five days, its `estimated_overage_spend` would be the window's sum, 4,500 cents.

Addable counters are summed in the same way, but a distinct count is never added up where that risks double-counting. Each such field is recomputed exactly over the window, approximated with typical error under 2%, returned as null, or, for creation-event counts whose daily values cannot overlap, summed exactly.